**Q: How do I get past "Could not move the new copy of this plugin version into <path>" in Claude Code?**

Start by freeing the folder. Close any other Claude Code sessions, editors, and terminals that are using the plugin's folder under `~/.claude/plugins/cache`, then run the install again. A busy folder is the usual reason Claude Code can't move the downloaded files into place.

A second fix applies when the message tells you to check the plugin cache folder's permissions. Restore your write permission on the folder the message names, free up disk space, and then repeat the install. From your shell, the install command is:

```shell
claude plugin install <plugin>@<marketplace>
```